Re-approval guidance is what Claude Tag may reply with in place of mentioning a Slack user group. The reply means the workspace's Claude app predates a Slack permission that group mentions need. Fixing it takes a Slack admin, who has to re-approve the app, so the person who tagged Claude in should pass the request along to one.